Organization Admin is the role needed to configure Anthropic Human Review for a workspace on Claude Platform. This setting determines whether approved reviewers at Anthropic can examine what automated safety monitoring finds. The admin makes the change on the Data retention page at platform.claude.com/data-controls/retention. The new value may not take effect at once, since applying it can take up to 2 hours.